When a defect has happened before and the earlier fix did not hold, the value to record is `recurrence_prior_capa_failed`. If the earlier corrective and preventive action (CAPA) worked and the present problem is something new, the value is `recurrence_prior_capa_held`. A search that was carried out and turned up nothing yields `first_occurrence`. These three recurrence outcomes belong to the `ncr-writeup` skill in Anthropic's Claude for Manufacturing plugin, which requires that they stay separate and never be merged.